**"I passed this server in code, so why isn't it marked as mine?"**

Diego supports a team's TypeScript Agent SDK bot and is reading logs of where each MCP server came from. A server that the bot's code supplies is labelled `dynamic`, and another has an odd name full of colons.

Both are expected values of `McpServerProvenance` (Agent SDK v0.3.274 or later), whose `source` field says where a server's definition came from:

| How the server was defined | `source` |
| - | - |
| Provided by a plugin | `plugin` |
| Listed in `.mcp.json` | `project` |
| Passed in the `mcpServers` option, other than an in-process SDK server | `dynamic` |

The colons belong to a plugin-provided server, whose `name` takes the scoped form `plugin:<plugin-name>:<server-name>`. The `dynamic` label means the application passed that server in `mcpServers` and it isn't an in-process SDK server. An in-process server that the application registered reports `sdk`.